**Q: My orchestrator fans out lots of small, clearly defined jobs to subagents. Which effort setting should those workers use on Claude Fable 5.2?**

Try `low`. On Claude Fable 5.2 that effort level suits well-specified tasks, quick back-and-forth, and high-volume workloads, and intelligent, fast subagents are a prime example of the last category.

Coding jobs are reasonable candidates too. Claude Fable 5.2 performs better on coding evaluations at `low` effort than past models did, and in Anthropic's testing it scored close to what Claude Fable 5.1 achieved at higher effort. Check the result on your own evals. Also, Claude Fable 5.2 is more likely to stop early at lower effort, so give agentic workers system prompt text telling them to finish the whole task.